From 4+ hours down to minutes: that is the drop in document analysis time that Anthropic's case study reports for BlueFlame AI after the company put Claude to work. BlueFlame serves small investment teams that must analyze large sets of documents, such as those found in private equity deal rooms, and the reduction is one of the two headline numbers in the case study.